No improvement should be expected when a Claude API task finishes in a single call, when the wait that matters is on its very first call, or when the application reconstructs history instead of appending to it. Brief prompts tend to produce an inconclusive "can't tell". These limits follow from where the benefit lands: a shorter client-side time to first token (TTFT) on second and later calls. The lever with that profile is the message thread, which spares those calls from re-uploading the conversation.